A supply chain director wants to buy a molded housing from one shop now while keeping the option of adding another shop in a few years. The bids show what the mold costs but say nothing about who keeps it.

That omission is covered in the bid-comparability reference of the supplier-quote-request skill, which ships in Anthropic's Claude for Manufacturing plugin. Among the items a quote request should mandate is a statement of tooling ownership. The reference says that who owns the tooling at the end matters as much as the price, and that it decides whether a second source, meaning another supplier for the same part, is even possible later.

The director's request should make ownership a required item in every bid, next to the separately priced tooling, so the answer is visible when the offers are compared.